When testing a Zoom webhook integration, a developer who wants to look at the webhook logs opens the app, goes to Webhooks, and then selects Logs. That App → Webhooks → Logs path is inside the Zoom Marketplace portal. The location comes from the subscriptions reference of the webhooks skill in the Zoom plugin for Claude, which is published in Anthropic's `knowledge-work-plugins` GitHub repository.